**Q: Who on a legal team is the regulatory-legal plugin in claude-for-legal built for?**

Three roles, each with a different relationship to it. Compliance or regulatory counsel have the hands-on workflows: maintaining the watchlist, triaging gaps, and coordinating policy updates. Privacy or product counsel are on the receiving end, getting filtered alerts that are relevant to their own area. The GC (general counsel) is the escalation recipient, the person to whom material gaps with deadlines are sent. Those are the roles and primary workflows that Anthropic's README for the Regulatory Counsel Plugin lists.